Priya maintains a mobile app's repository and wants its dependencies checked every week while her laptop is closed. She starts setting this up in her browser, expecting a small dialog, and a whole page opens instead.

She is creating a Claude Code cloud scheduled task (formerly a routine), a saved prompt that runs automatically in the cloud. The feature is in research preview on Pro, Max, Ultra, Team and Enterprise plans. The full page, titled **New scheduled task**, has these fields:

- **Name**.
- **Instructions**: the prompt. The same box selects the model, the effort level if the model offers one, the repositories and the environment.
- **Select a trigger**: **Schedule**, **GitHub event** or **API**. **Add another trigger** combines several.
- **Connectors**: every connected connector is included by default.

Priya picks **Schedule** and removes the connectors that a dependency check doesn't need.